**Q: If the ip-legal triage looks good for our side, it goes ahead and writes the cease-and-desist letter, correct?**

It doesn't. The infringement-triage skill in claude-for-legal says plainly, "Do not draft automatically." It tells Claude to end the triage with recommended next steps and, when the user's role is non-lawyer, with the non-lawyer gate. Drafting comes up only as an offer, and only if the practice posture supports assertion. In that case Claude is told to offer a cease-and-desist through `/ip-legal:cease-desist` or a takedown through `/ip-legal:takedown`. The posture is read from the practice profile, where the enforcement posture is stated as aggressive, measured or conservative. Where the posture doesn't support assertion, the condition for the offer isn't met.